**`Sandbox settings can't be changed here` (Claude Code)**

`Sandbox settings can't be changed here` is an error that stops the `/sandbox` command in Claude Code. It appears because at least one of these Bash sandboxing keys is set in managed settings or with the `--settings` flag:

- `sandbox.enabled`
- `sandbox.autoAllowBashIfSandboxed`
- `sandbox.allowUnsandboxedCommands`

Bash sandboxing is the feature that limits where Claude's shell commands can write and which hosts they can reach. One key from either source is enough to trigger the message.